An email from the IT office tells a parks department planner that a new Claude add-on for drafting reports is ready for her team. The message has no attachment and no download link, so she replies asking where the file is.

She doesn't need a file. The add-on is a plugin, a package that gives Claude extra capabilities such as skills and slash commands in one step, and her administrators have already made it available inside Claude Desktop for Claude for Government. To install it, she goes to **Plugins** in the sidebar, opens the plugin in the list of those her administrators offer, and clicks **Add**. It then belongs among her installed plugins, which **Your plugins** lists. If her Claude Desktop is earlier than version 19.9903.0, she selects **Discover** on that page to see the administrators' plugins.